"Your admin needs to approve access" is a message on the Claude for Outlook setup screen. It concerns the one-time approval to read the mailbox, which features that look beyond the open email need, such as triage, search, and free/busy lookups. The user selects "Copy link for your admin", sends the link to the Microsoft 365 administrator, and selects "I've been approved" after the administrator approves.